Lena inherited an old script that writes the first few words of Claude's reply itself so the model carries on from there. She is trying to understand how the same trick was expressed in Anthropic's two APIs.

The technique is called mid-response prompting, or pre-filling. The Claude documentation used as the knowledge base in the Claude Cookbook guide "Retrieval augmented generation" (July 2, 2024) described it differently for each API. With the Text Completions API, a developer pre-filled part of the response directly in the prompt. With the Messages API, the developer set the last message to have the assistant role, and the response continued from that message.

So Lena's opening words, placed in the prompt text under Text Completions, corresponded to a final assistant-role message under Messages. This description dates from July 2024 and was written for the older models of that period.